**Q: I was poking around Anthropic's skills repo and found a file called python_mcp_server.md. What is it for?**

That file, `skills/mcp-builder/reference/python_mcp_server.md` in the anthropics/skills GitHub repository, is titled "Python MCP Server Implementation Guide". It is a reference document inside the mcp-builder skill. Skills are folders of instructions, scripts and resources that Claude loads dynamically to improve performance on specialized tasks.

The guide gives Python-specific best practices and examples for implementing MCP servers with the MCP Python SDK. By its own overview, it covers five areas: server setup, tool registration patterns, input validation with Pydantic, error handling, and complete working examples.